**Renaming a step and attributing errors in Claude Code Action**

Renaming the step with the ID `run` in Claude Code Action's `action.yml` is a two-place change, since outputs like `execution_file`, `branch_name` and `github_token` point at `steps.run.outputs.*` and the outputs section must be updated to match. Error reporting in the anthropics/claude-code-action repository has its own subtlety. The tracking comment words a failure differently depending on whether it happened during prepare or during execution. The catch block in `run.ts` draws that distinction using `prepareCompleted`.